**A subclass matches its parent's test: TypeScript and Claude API network errors**

An `instanceof` test against a parent class also succeeds for its subclasses, so testing the parent early absorbs the more specific case. In the Anthropic TypeScript SDK for the Claude API, network failures are that case: `APIConnectionError` descends from `APIError` and must be tested ahead of it. The complete sequence handles 404 with `Anthropic.NotFoundError`, 429 with `RateLimitError`, the network with `APIConnectionError`, and finishes with `APIError`. The ending looks like this, where `e` is the caught error:

```typescript
if (e instanceof Anthropic.APIConnectionError) { /* first */ }
else if (e instanceof Anthropic.APIError) { /* last */ }
```